When the link between an organization and a GitHub App installation is removed, the organization's Claude Code features lose the ability to work on that GitHub account's repositories through it. This holds for installations of both the Claude GitHub App and the Claude Approvals GitHub App, on a GitHub organization or a user account. The Claude Compliance API logs the removal in the activity list at `GET /v1/compliance/activities` as a `GitHubAppInstallationUnlinked` object with the type `github_app_installation_unlinked`.